**Q: A colleague told me Anthropic's HR Plugin only runs in Cowork. We use Claude Code, so are we out of luck?**

No, your colleague is mistaken. The HR Plugin, the `human-resources` folder in Anthropic's anthropics/knowledge-work-plugins repository on GitHub, was designed primarily for Cowork, which is Anthropic's agentic desktop application, but it works in Claude Code as well. It is a people operations plugin, and it helps with five areas of HR work: recruiting, onboarding, performance management, policy guidance and compensation analysis. Its README says it suits any HR team. You can use it standalone with your own input, and it does more once you connect tools such as your HRIS and ATS.